Swapping the order of two candidate responses and averaging both verdicts keeps placement from deciding a pairwise comparison in a Claude API eval. For each case, the model-based grader sees response X before Y, then Y before X. As an alternative, the eval can judge each case once and choose at random which response is A and which is B. Both methods address position bias in LLM judges.